**Listing a workspace's service accounts from the command line**

To see a workspace's service account members from a terminal, first obtain an `org:admin`-scoped OAuth access token, from `ant auth login --scope org:admin` or a workload identity federation rule. Send that token, never an Admin API key, as the bearer credential:

```bash
curl https://api.anthropic.com/v1/organizations/workspaces/$WORKSPACE_ID/service_accounts \
    -H 'anthropic-version: 2026-10-21' \
    -H "Authorization: Bearer $ANTHROPIC_API_KEY"
```

This curl command invokes the Claude API's beta List Service Account Workspace Members endpoint.